On his first day maintaining a climbing gym's route-description generator, a contractor is told to bring its Claude client library up to the current major version. The code predates 1.0 and imports `httpx` in several modules. He begins a spreadsheet of things that might break, mostly by guessing.

He can stop guessing. Version 1 of the `anthropic` Python SDK is built on `httpx2`, and objects from the `httpx` package (timeouts, clients, transports, limits) are rejected or fail at request time. Upgrading `httpx`-era code is covered in two places. One is the v1 migration guide, at `https://github.com/anthropics/anthropic-sdk-python/blob/main/MIGRATION.md`. The other is this command:

```
/claude-api upgrade python
```

Where the project still needs to import the HTTP library directly, the line to write is `import httpx2 as httpx`.